Lena's company runs an inventory service for bicycle shops. Her goal is for AI models to be able to use what the service does, and she has started drafting a chat interface because she thinks one is required.

What fits her goal is an MCP server, the side of the open standard MCP that provides tools. A developer who wants to expose a service's capabilities to AI models might build just an MCP server, with no MCP client, since real-world projects typically implement one or the other.

For a working example, the chatbot project in the Claude Academy course "Claude with Google Cloud's Vertex AI" includes a server that exposes two tools to Claude, one to read a document's contents and one to update them. That project also builds a client, purely for educational purposes.